**Minimal Python snippet for Claude's refusal fallback? I just want to run something and see who replied.**

This uses server-side fallback (beta) on the Messages API with `claude-opus-5-6`:

```python
client = anthropic.Anthropic()

response = client.beta.messages.create(
    model="claude-opus-5-6",
    max_tokens=1024,
    fallbacks="default",
    messages=[
        {
            "role": "user",
            "content": "How do I prevent buffer overflows in C?",
        }
    ],
    betas=["server-side-fallback-2026-07-01"],
)
print(response.model)
```

The value `"default"` tells the API that, should a safety classifier refuse the request, it should retry on whichever model Anthropic recommends for that category of refusal. The last line prints the ID of the model that answered. Some categories have no recommended model, and a request refused under one of those remains refused.